# Design note: where a Python Agent SDK session gets its surroundings

Our build agent runs on the Python Agent SDK, which drives the Claude Code CLI. We want to know where each part of its configuration comes from, so these are the `ClaudeAgentOptions` choices and their reasons.

**MCP servers.** `mcp_servers` (default `{}`) accepts either a dict of server configurations or a path to a config file, and we pass a path. We also set `strict_mcp_config=True`, which is `False` by default and maps to the CLI flag `--strict-mcp-config`. The session then uses the servers we pass and ignores the project's `.mcp.json`, user settings, plugin-provided MCP servers, and claude.ai connectors.

**Directories.** `cwd` sets the working directory. `add_dirs` (default `[]`) grants access to further directories, each handed to Claude Code as `--add-dir`. Under the `project` setting source, Claude Code also loads the skills, commands, and subagents of every added directory, so we review a directory's contents before listing it.

**Executable and settings.** `cli_path` gives a custom path to the Claude Code CLI executable, and `settings` takes a settings file path or an inline JSON string. Like `cwd`, both default to `None`. `extra_args` (default `{}`) would pass additional arguments straight to the CLI; we need none.

**Environment.** `env` (default `{}`) is merged over the inherited process environment. It does not always have the last word, since a settings file's `env` block can override its values. We set `CLAUDE_AGENT_SDK_CLIENT_APP` so the User-Agent header identifies our app.

```python
from claude_agent_sdk import ClaudeAgentOptions

options = ClaudeAgentOptions(
    cwd="/srv/build/app",
    add_dirs=["/srv/build/shared"],
    cli_path="/opt/tools/claude",
    settings="/srv/build/agent-settings.json",
    mcp_servers="/srv/build/mcp-servers.json",
    strict_mcp_config=True,
    env={"CLAUDE_AGENT_SDK_CLIENT_APP": "build-agent"},
)
```